**Branching from inside a second working copy**

Jonas, a game tools programmer, keeps his main checkout on the release branch and does his experiments in a second working copy of the same repository, a linked git worktree on a prototype branch. He runs Claude Code there and wants to know which commits a further isolated copy will contain: the release ones or the prototype ones.

His settings include this:

```json
{
  "worktree": {
    "baseRef": "head"
  }
}
```

In Claude Code, `worktree.baseRef` set to `"head"` makes new worktrees branch from the current local `HEAD`. Inside a linked worktree, `"head"` resolves to that worktree's own `HEAD`, not the `HEAD` of the main checkout. A worktree Jonas creates from his prototype copy therefore starts from the prototype branch's latest commit. With the default value, `"fresh"`, it would branch from `origin/<default-branch>` instead.